find-leads is one of five components in the Meerko plugin on the Claude marketplace. According to the plugin's listing, it builds a lead list from the user's ideal customer, and the leads come with verified emails. It uses the Meerko MCP (Model Context Protocol) server. Meerko as a whole is described as "the open-source outbound engine", and finding B2B leads and verifying their work emails are among the tasks that it lists.